GitHub's "open source" badge should not be relied on; the license text itself has to be read. Where an earlier release of a package was permissive and the current release is source-available, the version pin matters. Both warnings appear in `/oss-review`, a skill in the ip-legal plugin of Anthropic's claude-for-legal repository, whose list of non-OSI licenses posing as open source consists of SSPL, BUSL, Commons Clause, Elastic License and Confluent Community.